A badge on a chart in Claude Data can signal that the query underneath is one the organization's data team approved as official. The team certifies such a query so that new dashboards are able to reuse it, and every chart that draws on it then carries the badge. Anthropic calls these approved, reusable queries certified queries, and they are generally available in Claude Data on Team and Enterprise plans.